Preparing a status note for the board, a general counsel sees a trademark's §8 declaration listed as "filed" in the company's tracker and is about to write that the mark is safe. The tracker is the register kept by the portfolio skill in the ip-legal plugin of Anthropic's claude-for-legal repository, and that entry proves less than it appears to.

The skill does not verify deadlines against the USPTO TSDR, WIPO or any other registry, and it does not read office records. It computes deadlines from the dates it is given, so the register is a working copy and the registry is the source of truth. A §8 shown as "filed" means that someone told the skill so, not that the USPTO accepted it. Before reporting, counsel should confirm acceptance through TSDR or the company's IP management system.